**Q: If I sign in to the Taokeh connector for one of my companies, that connection only covers that company, and I see what I'm granting first. Have I got that right?**

You have. Sign-in to the Taokeh connector, which links Claude to the Taokeh accounting software, uses OAuth. Before anything is granted, a consent screen names the company and the access that you are giving. Each connection is then bound to that one company, so a connection approved for one Taokeh company does not extend to another. The consent screen is where you can confirm that the company named is the one you intend to link to Claude.